**More models, connected tools and more languages for spoken chats with Claude**

A wider choice of models, access to connected tools and many additional languages all arrived together for people who speak to Claude instead of typing. Claude Opus and Claude Sonnet joined Claude Haiku as models for spoken conversation, and connected services like Gmail and Slack became reachable by voice. Anthropic announced these three additions on July 23, 2026, as a beta update to Claude's voice mode.